How long should a saved Zoom access token stay in the cache? Olumide, a freelance integrator building a coaching app, does not want the cache entry to last right up to the token's final second.

The `TokenBroker` in the Zoom plugin's distributed meeting fallback reference (`anthropics/knowledge-work-plugins`), a central component that caches and refreshes tokens, answers with this code after each refresh:

```ts
const fresh = await this.fetchToken();
const value = {
  accessToken: fresh.access_token,
  expiresAtMs: Date.now() + fresh.expires_in * 1000,
};
await this.cache.put('zoom:s2s-token', value, Math.max(60, fresh.expires_in - 90));
```

Two fields are stored: `accessToken`, and `expiresAtMs`, which is the current time plus `expires_in * 1000`. The cache TTL (time to live) is given in seconds as `Math.max(60, fresh.expires_in - 90)`. It is 90 seconds shorter than the token's lifetime but never under 60 seconds. An `expires_in` of 600 would give a TTL of 510 seconds, and one of 120 would give the floor of 60.